A reference librarian at a county library keeps meeting patrons who have a civil court date and no lawyer. He wants to know whether these patrons are unusual, and whether any tool treats them as its main audience.

The Claude marketplace listing for Courtroom5 speaks to both questions. It says that Courtroom5 "provides legal guidance to the 80% of civil litigants who appear in court without an attorney." By the listing's figure, going to civil court unrepresented is the common case: four of every five litigants do it. The 80% number is the listing's claim, so the librarian would attribute it to the Courtroom5 listing when repeating it. Courtroom5 is a plugin that can be added to Claude, and its guidance concerns civil matters across all 50 US states.